The Claude GitHub App is how Claude Tag, Claude working in Slack channels, reaches GitHub. Only an owner of the GitHub organization can install it. A team that plans to give Claude code work links its GitHub organization to install the app and then grants repositories. When the Claude organization hasn't installed the app, setup offers a **Connect GitHub** step after workspace pairing, and clicking **Skip** postpones the connection.